**Estimating how many permission prompts auto mode could take on**

How many permission prompts could auto mode have handled in a user's recent Claude Code sessions? Version 2.1.281 of Claude Code added an estimate of that count and presents it as an auto mode recommendation. A user finds the recommendation by running the command that it was added to:

```
/insights
```